The use-case-triage skill in the ai-governance-legal plugin, from Anthropic's claude-for-legal repository, lists "It's just internal" among its edge cases and holds that the argument doesn't change the analysis. Its reasoning is that internal AI use affecting employees, such as screening, monitoring or evaluation, is often higher-risk than customer-facing AI. Claude is instructed to flag this point if the user implies that an internal scope reduces the risk of a use case.